Resending the entire history with every request can be avoided in a multi-turn conversation built with the Anthropic Ruby SDK. When the conversation is held on the server, a request carries just the messages that are new. The beta feature that does this is the message thread. You build one from the same parameters that `client.beta.messages.create` accepts, such as `model` and `max_tokens`, and it stays silent until the first turn happens. The method to call is `client.beta.messages.thread`.

```ruby
thread = client.beta.messages.thread(model: "claude-sonnet-5-6", max_tokens: 1024)
reply = thread.send_message({role: :user, content: "Hello"}) # first request
```